Two engineers building a construction cost estimator on Claude disagree. One says their new Amazon S3 bucket already has its own encryption key, so the topic of keys is closed. The other believes that the workspace can't use the bucket until a second key exists.

Neither is quite right. They are setting up customer-owned storage, the Enterprise Frontier Safeguards (EFS) feature, in beta, that keeps a workspace's Sealed Safety Data in a bucket in your own cloud account. The bucket has its own KMS key. A customer-managed key for the workspace is an additional thing beyond that bucket key. Anthropic strongly recommends one for a workspace that uses customer-owned storage, but doesn't require it. The workspace can therefore use the bucket without one, and the pair should find out what a customer-managed key adds before they decide whether to go without it.